When a user declines an action, two outcomes are wanted: nothing happens, and Claude finds out. In the beta tool runner (`BetaToolRunner`) of the Claude API's Go SDK, one step yields both. The tool's handler checks for approval and, on refusal, returns an error before doing any work. The work is skipped, and the runner passes the error on to Claude in a `tool_result` marked `is_error: true`.

```go
if !approved(input.To) { // the application's own check
    return anthropic.BetaToolResultBlockParamContentUnion{}, fmt.Errorf("denied by the user: %s", input.To)
}
```